The restrictive covenants check in the nda-review skill, part of the commercial-legal plugin in Anthropic's claude-for-legal repository, has Claude search an NDA for non-solicits covering employees or customers, non-competes, exclusivity, and any restriction on who else the receiving party can engage with. Claude is to apply the team's playbook from the plugin's CLAUDE.md file. Where the playbook is silent, the skill tells Claude to ask, on the grounds that restrictive covenants are jurisdiction-sensitive and the team's posture matters.